**We record token totals per job. For a canceled Claude Managed Agents dream, when are the numbers final?**

Not necessarily at the moment of cancellation. A dream (the research preview job that curates a memory store) switches to `canceled` immediately, yet its `usage` fields might keep changing for a few seconds while in-flight work winds down. Poll until `usage` stabilizes, then record it. One way in the Python SDK:

```python
import time

client.beta.dreams.cancel(dream.id)
previous = None
while True:
    usage = client.beta.dreams.retrieve(dream.id).usage
    current = (
        usage.input_tokens,
        usage.output_tokens,
        usage.cache_read_input_tokens,
        usage.cache_creation_input_tokens,
    )
    if current == previous:
        break
    previous = current
    time.sleep(10)
```

The loop exits once two consecutive reads match. Skip this step if you don't need the final count.